Yuki is writing an onboarding cheat sheet for her team's Model Context Protocol (MCP) debugging workflow. Her draft has one long table of command-line options, on the assumption that any option works whether a colleague uses the browser, a script or the terminal interface.

The MCP Inspector does not divide its flags that way. The `mcp-inspector` launcher, which `npx @modelcontextprotocol/inspector` runs, owns only the mode flag (`--web`, `--cli` or `--tui`) and `-h` / `--help`. Everything else is defined by the client: `--catalog`, `--config`, `--server-url`, `--transport`, `--method` and the OAuth flags. The Web, CLI and TUI clients do not all define the same set.

Yuki therefore organizes her sheet by owner, with a short part for the launcher and one part per client. For the CLI part she runs:

```bash
mcp-inspector --cli --help
```